At a language-tutoring company, the backend adds up the token counts from each Claude API response and stores a running total. At month end, the accountant has nothing to check that total against before matching it to the Anthropic bill.

For a Claude Console organization, the Usage and Cost API covers both needs. Its usage endpoint, `/v1/organizations/usage_report/messages`, returns precise token counts and usage patterns, so the team doesn't have to rely solely on response token counting. It measures uncached input, cached input, cache creation and output tokens. For cost reconciliation, meaning matching internal records with Anthropic billing, finance and accounting teams can draw cost data from `/v1/organizations/cost_report`.

Both endpoints require Admin API credentials. The Usage and Cost API is legacy, so a team with no existing integration should build on the Usage and Cost Analytics API (beta).